Dario is building an inventory spreadsheet of the outside-service logins that his organization's Claude Tag Bundles hold, and he needs column names before writing the export script.

He can take them from the beta Get Bundle Credential endpoint of the Claude API, `GET /v1/organizations/claude_tag/bundles/{bundle_id}/credentials/{credential_id}`. On success it answers with HTTP 200 and a `BetaClaudeTagBundleCredential` object, which describes a secret a Bundle holds for an outside service. The example response carries eleven fields: `id`, `allowed_hosts`, `auth`, `bundle_id`, `created_at`, `display_name`, `last_used_at`, `path_prefixes`, `read_only`, `type` and `updated_at`. In that example `type` is `"bundle_credential"` and `display_name` is `"Internal billing API"`. Dario needs no column for the secret, since the endpoint doesn't return it.